**`fallback_has_prefill_claim`**

`fallback_has_prefill_claim: true` appears in `stop_details`, alongside `fallback_credit_token`, when a Claude Fable 5 request is blocked by a safety classifier in the middle of streaming output. It is a grant that lets the subsequent Opus 4.8 request append the partial output as an assistant prefill and continue from where Fable 5 stopped, something normally not allowed on Opus 4.8. When continuing without server-side fallback, use this grant rather than pasting the partial response into a completed assistant turn.